On Windows, a Claude Code plugin may remain in `/plugin` or `claude plugin list` even though `claude plugin uninstall` succeeded at project or local scope. The clue is in the JSON listing:

```shell
claude plugin list --json
```

If you uninstalled from `C:\work\app` and the surviving row has a `projectPath` such as `c:\work\app`, the folder was recorded under two spellings. One uninstall deletes only one record, and the other stays in `installed_plugins.json`, the file where both install records were stored.